A silent invalidator is a dynamic piece of a Claude API prompt prefix, such as a timestamp or an unsorted JSON dump, that stops prompt caching from matching. It has three fixes. Move the piece after the last `cache_control` breakpoint, the marker that ends the cached prefix. Make it deterministic, so that it renders the same bytes every time. Or delete it, if it isn't load-bearing.

```python
text = json.dumps(d, sort_keys=True)  # the "make it deterministic" fix
```